For work with tracked time, the listed tool names cover a timer, a report and individual entries. The timer appears in `get_running_timer` and the report in `get_time_report`, while time entries appear in both `list_time_entries` and `delete_time_entry`. These four time-tracking tools are listed for the Harvest plugin, which lets users track time in Harvest without leaving Claude.